Fallback credit on Claude Platform changes how cached input is billed when a refused request is retried on another model, called the fallback model. A prompt cache belongs to a single model, so the retry writes the conversation to the fallback model's cache. With fallback credit, the portion that was already cached is billed at the cache read price instead. That read price differs by model.